**Q: Naming my Node MCP server for Jira. Thinking "JiraTickets_v2_2025". Fine?**

That name breaks several rules in the Node/TypeScript guide of Anthropic's mcp-builder skill, the guide for v1 of the MCP TypeScript SDK. It says Node/TypeScript MCP servers must follow the format `{service}-mcp-server`, in lowercase with hyphens. Its examples are `github-mcp-server`, `jira-mcp-server` and `stripe-mcp-server`. The name should also be general rather than tied to specific features, descriptive of the service or API being integrated, easy to infer from the task description, and free of version numbers or dates. Your candidate uses capitals and underscores, narrows the scope to tickets, and includes both a version and a year. Under the guide's convention it would be `jira-mcp-server`.